# Troubleshooting: EFS Access Does Not Appear in the Claude Console

These entries apply to a company setting up to offer Enterprise Frontier Safeguards (EFS) to its customers on Claude Platform, after the terms have been accepted.

## Symptom: there is no Configure button

A **Configure** button on **Enterprise Frontier Safeguards**, on the Programs page at platform.claude.com/settings/programs, is the sign that an organization has EFS access. First confirm that the Console has the right organization selected, namely the one that carries your customers' traffic. Then wait a few minutes and reload the page.

## Symptom: Configure is there, but Encryption keys is not

Access to customer-managed keys can arrive a day later than EFS access. Open the Data retention page at platform.claude.com/data-controls/retention, select **Organization**, and look for **Encryption keys**. If you plan to use a key, yours or a customer's, hold off on registering it and on creating the workspace until that item shows up. When a day has passed without it, ask your account team or contact support. Keys are optional, so this wait concerns only companies that want one.

## Situation: the organization had EFS for internal use only

An organization that has EFS solely for your own use, or had it that way in the past, needs an extra check before you continue. Have your Anthropic account team confirm that you can offer EFS to customers. If you have no account team, reach the Anthropic sales team at claude.com/contact-sales.

## Situation: Customer use was never offered

If the EFS card in the Verification Portal did not mention your customers and no **Customer use** option appeared, go no further and ask your account team. Where the option does appear, it is chosen before accepting the terms, and you cannot reverse it yourself.